# Embeddings for applications built on Claude

A text embedding is a numerical representation of a piece of text. Because embeddings let a program measure how close two texts are in meaning, they support tasks such as search, recommendations and anomaly detection.

Anthropic does not offer an embedding model of its own. A developer who builds on the Claude API and needs vectors gets them from another provider. Anthropic's embeddings guide covers one such provider, Voyage AI by MongoDB, which has a wide variety of models and capabilities. The guide still advises assessing a variety of vendors to find the one that best suits the use case.

Three factors help in comparing vendors:

1. **Dataset size and domain specificity.** A model trained on more data, or on data closer to the domain being embedded, generally produces better embeddings for that domain.
2. **Inference performance.** Embedding lookup speed and end-to-end latency matter, particularly in large-scale production deployments.
3. **Customization.** Some providers offer continued training on private data or specialization for very specific domains, which can improve results on unique vocabularies.

Voyage AI makes two kinds of model. Its embedding models come in general-purpose, multimodal, contextualized and domain-specific varieties. Its rerankers take a query and a list of documents and order the documents by relevance. The method to call depends on the family:

| Family | Method |
| --- | --- |
| Text embedding models | `embed()` |
| Multimodal embedding models | `multimodal_embed()` |
| Contextualized chunk embedding models | `contextualized_embed()` |
| Rerankers | `rerank()` |